Change routes and pull request access in the Model Context Protocol (MCP) Governance Working Group's rules were brought into agreement with current policy on 2026-12-17. The charter states that pull request creation on the specification repository is limited to members of the `modelcontextprotocol` GitHub organization. The December 2026 adjustment was recorded as the fourth entry in the Changelog of the Governance Working Group charter.